**Our Owner already enabled the Slack connector for our Claude Team org. Why am I still being asked to log in to Slack?**

That's expected. On Claude Team and Enterprise plans, connector access permissions are enforced at the user level. When an Owner or Primary Owner enables a connector, it becomes available to the organization, but each user still needs to authenticate with the third-party service the first time they use it. Claude inherits your permissions from Slack, so it can't reach channels that you can't access.

That login step doesn't apply to a connector that uses a shared credential. With auto-connect, also on Team and Enterprise plans, a connector is authorized once for the whole organization and members inherit access automatically on first login.